**From general-purpose assistant to codebase-specific tool**

Making Claude Code fit one particular codebase, instead of acting as a general-purpose assistant, begins with a small amount of written context, in Anthropic's account. Its November 25, 2025 guide advises first recording the basic project structure along with build documentation. Later additions should come from real friction met in day-to-day work. All of this goes in the project file that the guide credits with the change, CLAUDE.md.